`schema_enforcement_failed` is a stop reason that Claude Sonnet 5.6 can return when a response doesn't match the schema that the developer supplied. Such mismatches are rare. The stop reason applies to structured outputs and to strict tool use, and Claude Sonnet 5.5 never returns it. On Amazon Bedrock, the mismatch produces an error in its place. Code should check the stop reason and handle failures before it parses JSON or runs a strict tool call.